To send Messages requests to Claude as a batch from a shell, wrap each one in an entry with a `custom_id` and `params`, then post the JSON with three headers: the content type, the API version and an `Authorization` bearer token taken from `$ANTHROPIC_API_KEY`.

```bash
curl https://api.anthropic.com/v1/messages/batches \
    -H 'Content-Type: application/json' \
    -H 'anthropic-version: 2026-10-21' \
    -H "Authorization: Bearer $ANTHROPIC_API_KEY" \
    -d '{"requests": [{"custom_id": "my-custom-id-1", "params": {"max_tokens": 1024, "messages": [{"content": "Hello, world", "role": "user"}], "model": "claude-opus-5-5"}}]}'
```

The endpoint receiving this `claude-opus-5-5` request is the Claude API's Create a Message Batch method.